An IT trainer in Lyon, Céline, is installing Claude Code in PowerShell when an error complains about a command she never typed. She wonders whether some Windows component is missing. In English the error reads:

```text
System.Xml.XmlDocument : The term 'System.Xml.XmlDocument' is not recognized as the name of a cmdlet, function, script
file, or operable program.
```

The real meaning is that the response from the install URL wasn't the Claude Code install script. When `irm` can parse a response as XML, it hands back an XML object in place of text, and `iex` then attempts to run that object's type name as a command. The genuine script is PowerShell code, which doesn't parse as XML.

Céline's French system may phrase the sentence differently, since wording shifts with PowerShell version and system language. The type name `System.Xml.XmlDocument` never changes, so that is what to match on.